**Does staying out of auto mode remove the need for egress limits?**

Leaving auto mode off does not put a prompt in front of shell network traffic in a Claude Code self-hosted environment (public beta on Team and Enterprise plans). A session's shell egress proceeds unprompted, so the operator needs default-deny egress, a network-level limit on outbound destinations, regardless of permission mode. The cause is the tool set that is pre-approved by default, which already includes `Bash`.